`citations` is an array on Claude's `text` blocks that is always enabled for the web search tool on the Claude Messages API. Its items have the type `web_search_result_location` and give the source's `url` and `title`, a `cited_text` excerpt of at most 150 characters, and an `encrypted_index` to pass back in multi-turn conversations:

```json
{
  "text": "Claude Shannon was born on April 30, 1916, in Petoskey, Michigan",
  "type": "text",
  "citations": [
    {
      "type": "web_search_result_location",
      "url": "https://en.wikipedia.org/wiki/Claude_Shannon",
      "title": "Claude Shannon - Wikipedia",
      "encrypted_index": "Eo8BCioIAhgBIiQyYjQ0OWJmZi1lNm..",
      "cited_text": "Claude Elwood Shannon (April 30, 1916 – February 24, 2001) was an American mathematician, electrical engineer, computer scientist, cryptographer and i..."
    }
  ]
}
```

Token usage, input or output, excludes `cited_text`, `title` and `url`.